Despite how it reads, **API / Terraform read-only mode** in claude.ai does not make the Claude Tag API or Terraform read-only. The setting turns on Claude Tag read-only mode, and the limits fall on people making changes by hand in claude.ai and Slack. Every endpoint of the Claude Tag API, a beta for Claude Enterprise organizations only, responds the same way whether the mode is on or off.